A product manager at a greenhouse-automation company sketches a report with one bar per agent and one per environment. The company runs on Claude Platform on AWS, and the developer checks whether the data exists before building anything.

It doesn't on that platform. The Usage and Cost Analytics API (beta) offers both its usage and cost endpoints on Claude Platform on AWS, but seven dimensions (the fields that results can be broken down by) are `null` on every row. Four belong to Claude Managed Agents: `agent_id`, `environment_id`, `deployment_id` and `session_id`. The other three are `user_profile_id`, `claude_tag_category` and `claude_tag_user_id`.

Since no row carries a value for these fields, a breakdown by any of them can't tell one agent, environment or user profile from another. The report has to be designed around a dimension outside that list, such as `model` or `workspace_id`.